**Bringing in an outside studio with a fixed allowance**

A theme park hires an external studio to prototype character dialogue. The park's engineer plans to grant the studio access on the Google Cloud project that production uses, create a workspace for them, and limit that workspace to $500 a month.

On Claude Models on Google Cloud (Anthropic managed), where Google Cloud handles access to the Anthropic-run Claude API, this plan leaves a gap. IAM roles granted on a project let the team use every workspace in it, so the studio could send requests through the production workspace, outside the $500 limit.

To restrict one team:

1. Give the studio its own Google Cloud project, with its own Anthropic organization.
2. In the Claude Console, set **Monthly spend limit** for that organization at `platform.claude.com/spending/spend-limits`.

Spend is counted at list prices, and recent usage can take a few hours to count, so some billed overshoot is possible.